Pasted text, a link to a document system, or an uploaded PDF, DOCX or other document file: any of these will get a non-disclosure agreement into screening. If the user gives no agreement at all, Claude is instructed to ask for one. This intake step is Step 1, "Accept the NDA," of the triage-nda skill that Anthropic publishes in the Legal plugin of its knowledge-work-plugins repository on GitHub.